**Is there an org-wide view of Claude fast mode consumption, or must I add up individual responses myself?**

Use the Usage and Cost Analytics API, which is how you track fast mode usage and costs across an organization. Fast mode, enabled with `speed: "fast"` on a Messages API request, gives up to 2.5x higher output tokens per second at premium pricing.

Two other places answer narrower questions. The `usage.speed` field in a single response shows whether that one request ran at `"fast"` or `"standard"` speed. The Rate limits page in the Claude Console shows your fast mode rate limits. For usage and spending across the whole organization, go to the Usage and Cost Analytics API.